`span.outcome_evaluation_start` is an event type in the Claude Managed Agents beta. It appears in sessions that have an Outcome, meaning a rubric that a separate grader agent checks the work against. The event marks the handoff: the writer agent has finished a draft or a revision, and the grader begins evaluating the artifact. In this Python SDK example, `iters` counts completed grading passes.

```python
iters = 0
with client.beta.sessions.events.stream(session.id, betas=["managed-agents-2026-04-01"]) as stream:
    for ev in stream:
        if ev.type == "span.outcome_evaluation_start":
            print("writer · " + ("draft" if iters == 0 else f"revision {iters}"))
        elif ev.type == "span.outcome_evaluation_end":
            iters += 1
```